# Worked Example: Analyzing a Stack of Market Reports with Claude

An analyst has three market reports, about 400 pages in total, and has to recommend which region to enter first. She works with Claude, Anthropic's AI assistant.

**Step 1: check the size.** The context window is the amount of material Claude can consider in a single conversation, measured in tokens. It can ingest 200K+ tokens, or about 500 pages of text or more. By that estimate, her 400 pages fit in one conversation. For a much larger collection, up to 1M tokens are available on Pro, Max, Ultra, Team and Enterprise plans, and only when using a supported model.

**Step 2: upload and orient.** She uploads the reports and writes:

> "Summarize what each report says about demand by region, and note where they disagree."

Making sense of complex information in uploaded documents and compiling findings are both part of Claude's research and analysis work.

**Step 3: widen the question.** Next she asks which research angles she has not considered, and asks Claude to analyze the data in the reports for insights that bear on her choice.

**Step 4: reason through the recommendation.** Weighing regions against each other calls for careful analysis. Claude can answer near-instantly, but it can also take time to reason first, a capability called Thinking. With Thinking, Claude goes through the problem step by step before it answers. Her final prompt:

> "Weigh the regions on demand, competition and cost, then recommend one and explain why."